Ines is trimming a configuration draft before pushing it to a university lab's workstations, which run Claude Desktop on 3P. The machines have never had such a file, and she is about to delete a line that looks like boilerplate:

```json
{
  "parentSettingsBehavior": "merge",
  "allowManagedHooksOnly": true
}
```

The file is Claude Code managed settings, and its purpose is to stop users' own hooks, which run at set points in a session. The first line has to stay. When a file is a device's first Claude Code managed settings, `"parentSettingsBehavior": "merge"` is what keeps it from displacing Claude Desktop's policy. Without it, the new settings can replace that policy, including the sandbox.

The rule concerns the file on the device. Where Code sessions get server-managed settings or a Claude apps gateway's `code` settings, Ines leaves the `parentSettingsBehavior` of those settings as it is.